A large enterprise that adopts AI across its development work still has governance and regulation requirements, and people's judgment still matters in the process. An approach that considers those requirements and keeps human judgment at its center is the one laid out in Claude Academy's AI-native SDLC playbook, a guide to transforming the full software development lifecycle rather than code production alone.